Ingrid is writing a proxy that sits between MCP clients and servers and tags messages with her own routing data. Before choosing key names, she needs to know which ones the protocol has already claimed in `_meta`, the field that carries extra metadata.

The Model Context Protocol (MCP) specification 2026-07-28 reserves these keys:

- `progressToken`: opts a request into progress notifications
- `io.modelcontextprotocol/protocolVersion`: protocol version for a request
- `io.modelcontextprotocol/clientInfo`: client name and version
- `io.modelcontextprotocol/clientCapabilities`: client capabilities relevant to a request
- `io.modelcontextprotocol/logLevel`: minimum log level the server should emit for a request
- `io.modelcontextprotocol/serverInfo`: server name and version
- `io.modelcontextprotocol/subscriptionId`: links a notification to its originating subscription
- `traceparent`, `tracestate`, `baggage`: OpenTelemetry trace context propagation

Ingrid puts her routing data under a vendor prefix such as `com.example/` and keeps clear of these names.